**Briefing: the claude-cookbooks content moderation evaluation**

*Subject.* Anthropic's anthropics/claude-cookbooks GitHub repository contains a cookbook titled "Content policy enforcement with Claude", in `capabilities/content_moderation`. Content moderation, as the cookbook defines it, is checking content against a written policy before it goes out and then publishing it, rejecting it, or sending it to a human reviewer. The cookbook ships with an evaluation of its moderation pipeline.

*What it measures.* Each decision the pipeline makes is compared to an expected label. The run uses the full pipeline and covers the labeled samples in all three of the cookbook's domains.

*Inputs.* The labeled samples for each domain are stored in `data/<domain>/samples.jsonl`.

*Code involved.* The script is `evaluation/run_eval.py`. It relies on two modules from the cookbook folder, `engine.py` and `pipeline.py`, which the cookbook's guide also imports.

*Requirements.* Two packages have to be installed, `anthropic` and `python-dotenv`, and an `ANTHROPIC_API_KEY` is needed. The working directory for the run is `capabilities/content_moderation/`.

*Commands.*

```bash
pip install anthropic python-dotenv
# from capabilities/content_moderation/ (needs ANTHROPIC_API_KEY):
python evaluation/run_eval.py
```

*Output.* The results of the run are written to `evaluation/results.json`, in the same `evaluation` folder as the script.